**Reference card: where Claude's text editor tool runs**

The text editor tool lets Claude view, create and edit text files through commands that the calling application executes. This card gathers its identifiers and its availability.

**Identifiers.** A Messages API request enables the tool with an entry in the `tools` array. The entry pairs the name `str_replace_based_edit_tool` with a versioned type:

```json
{
  "type": "text_editor_20250728",
  "name": "str_replace_based_edit_tool"
}
```

**Platforms.** The feature is stable everywhere it is offered.

| Platform | Status |
|---|---|
| Claude API | stable |
| Amazon Bedrock | stable |
| Amazon Bedrock (bedrock-runtime) | stable |
| Claude Platform on AWS | stable |
| Claude Models on Google Cloud (Anthropic managed) | stable |
| Claude Models on Google Cloud (Google managed) | stable |
| Microsoft Foundry | stable |

**Models.** Twenty models support the tool. Grouped by the version number in the identifier, they are:

- 5-6: `claude-opus-5-6`, `claude-sonnet-5-6`
- 5-5: `claude-opus-5-5`, `claude-sonnet-5-5`, `claude-haiku-5-5`
- 5-2: `claude-fable-5-2`, `claude-mythos-5-2`
- 5-1: `claude-fable-5-1`, `claude-mythos-5-1`
- 5: `claude-fable-5`, `claude-mythos-5`, `claude-opus-5`, `claude-sonnet-5`
- 4-8 and 4-7: `claude-opus-4-8`, `claude-opus-4-7`
- 4-6: `claude-opus-4-6`, `claude-sonnet-4-6`
- 4-5, with dated identifiers: `claude-opus-4-5-20251101`, `claude-haiku-4-5-20251001`
- Preview: `claude-mythos-preview`

**Data retention.** The tool is eligible for zero data retention (ZDR). It is a client-side tool, run in the developer's own environment. Restrictions on ZDR apply to Covered Models.